**Can any employee at my customer's company approve the link to my app? They also asked whether they can limit what we spend.**

Not just anyone can approve it. In Linked billing, the beta Claude Platform OAuth feature that lets customers pay for Claude usage in your product, the person approving your app must hold the Admin or Billing role in the customer's Claude organization. If your usual contact has neither role, someone who does must complete Claude's approval page.

Limiting spend is possible too. The approver has the option of setting a monthly spend cap for your app. Once the customer reaches that cap, the Claude API refuses requests that you bill to them.